**Q: Is the final assessment the very last thing in Claude Academy's Model Context Protocol course? I figured I'd be done once I took it.**

Not quite, because a lesson follows it. The closing part of the Claude Academy course "Introduction to Model Context Protocol" is called "Assessment and wrap up", and it holds two items: the quiz "Final assessment on MCP" and then the lesson "MCP review". MCP is the abbreviation for Model Context Protocol. After those two items, the course outline ends with a completion badge. The sequence at the end of the course is therefore the quiz first, the review lesson second, and the completion badge as the last entry in the outline.